After interviewing buyers who chose another vendor, Mei, a product marketer at a scheduling startup, has pages of different explanations and wants a way to group them.

Six common win/loss patterns, meaning recurring explanations for why deals are won or lost, appear in the competitive-brief skill of Anthropic's product-management plugin (repository anthropics/knowledge-work-plugins):

- **Feature gap**: a competitor has a specific capability you lack that is a dealbreaker.
- **Integration advantage**: a competitor integrates with tools the buyer already uses.
- **Pricing structure**: a different pricing model may fit better, even when it is not cheaper.
- **Incumbent advantage**: the buyer keeps what they have because switching cost is too high.
- **Sales execution**: a better demo, faster response or more relevant case studies.
- **Brand/trust**: the buyer chooses the safer or more well-known option.

Mei can match each interview against these six.